"Ship Code Faster with Claude Code on Vertex AI" is a webinar on Anthropic's claude.com site whose stated learning goals include getting up and running with Claude Code on Vertex AI. Three topics are named under that goal. The first is how the OAuth and API key authentication methods differ, the second is how environment variables behave across sessions, and the third is how to avoid "silent auth conflicts".